# Decision guide: which Claude API key should a workload use if its owner might leave?

When you choose a key for a workload in a Claude Console organization, consider what should happen on the day its creator is removed, whether by hand or through the Admin API that manages members programmatically.

**Should access end together with one person's membership?** A personal key fits. It has the permissions of its linked user, and it ceases to work when that user is removed from the organization. The same property makes it a poor choice for a shared job that must keep running.

**Must an automated system survive staff changes?** Consider a service account key. It acts as a service account, a non-human identity with an ID that starts with `svac_`. Removing the user who created the key leaves it working. Archiving the service account is the event that stops it.

**Is a workspace API key already in place?** It will also keep working after a user's removal. That protects the workload from an outage, and it means offboarding does not disable the key for anyone who still holds a copy. Include such keys in your offboarding review.

**Is the key in the Claude Code workspace?** Treat it as belonging to an individual. Each key there is tied to the member who created it and stops at that member's removal, so other people should not depend on it.

If the answers call for a new key, create it in the Claude Console, because the Admin API cannot issue API keys.